**Q: I figured the "only accept server-issued IDs" rule in Anthropic's commerce guide must apply to on-screen cards and subagents too, not only cart writes. Is that so?**

It is. Anthropic's September 2026 commerce agents guide has the harness accept only IDs the server issued to the session, and it extends that rule in both directions you mention. For the UI, presentation tools (the tools that render interface components) take IDs, and the server fills in the product, order, or change records itself, so a card only renders records the server supplied. For delegates, the merchant analysis subagent can read data but never adds to the set of IDs the agent is allowed to write to.